**If my plugin clears everything on the pre-submission checklist, is that all the Claude plugin directory asks of it?**

It isn't the whole requirement. The Claude plugin pre-submission checklist deals only with the automated checks in the developer portal, meaning the validation you run in the submission form and the scan that runs after you submit. Separately, every plugin in the Claude plugin directory has to follow the Anthropic Software Directory Policy, published at https://support.claude.com/en/articles/13145358-anthropic-software-directory-policy. A clean validation report shows that the automated checks found nothing to stop you, but the policy still applies to your plugin, so read it alongside the checklist before you submit.